A product manager, Chen, is about to share an existing project channel with a manufacturing partner. Claude already works in that channel, and Chen wonders whether the partner's staff could put it to work too.

They may well be able to. Where Claude Tag answers in a Slack Connect channel (one shared with another company), treat the channel's instructions and everything Claude Tag can use there as available to that company. Its people can read the replies and can ask for help with Claude Tag's connectors there. They can't ask when the organization is on an Enterprise plan with Who can tag Claude set to Only roles with Claude Tag access.

Before sharing, or before turning Claude Tag on in a Slack Connect channel, the admin checks the access bundles listed on the channel's page and removes the channel from any that shouldn't be used there.